Felipe is building an admin screen for a Zoom account. One tab has to show the account's text-message opt-in rules and let staff add, edit, view and remove them.

Zoom calls these SMS consent policies, and the Zoom Number Management API manages them on two paths. The inventory in the Zoom plugin of Anthropic's `anthropics/knowledge-work-plugins` repository gives:

```
GET    /number_management/sms_consent              ListSMSConsents
POST   /number_management/sms_consent              CreateSMSConsent
DELETE /number_management/sms_consent              DeleteSMSConsents
GET    /number_management/sms_consent/{consentId}  GetSMSConsent
PATCH  /number_management/sms_consent/{consentId}  UpdateSMSConsent
```

At `/number_management/sms_consent`, GET lists policies, POST creates one and DELETE deletes policies. A single policy, identified by `consentId`, is retrieved with GET and updated with PATCH. Felipe's remove button therefore calls the collection path, while his view and edit actions call the path with the ID. The base URL is `https://api.zoom.us/v2`.